Curve P-384, a validity of 825 days, and the subject `/CN=cma-server egress gateway` describe the certificate authority that self-hosted Claude Managed Agents uses for its `cma-egress` gateway on Kubernetes. Its extensions include `basicConstraints=critical,CA:TRUE,pathlen:0` and `keyUsage=critical,keyCertSign,cRLSign`. You create it under `umask 077` with `openssl req -x509 -newkey ec`, on OpenSSL 3.0 or newer. The private key would let its holder pass as any website to your sandboxes, so once the cluster has its copy, remove the local file `egress-ca.key`.